At a textile mill, one engineer monitors looms with a Rust service and another plans dye batches in Python. Both want long agent histories summarized automatically. The Rust engineer finds no helper that loops through tool calls, while the Python engineer finds one but no setting for it.

They've met the two separate reasons why client-side compaction, the SDK feature that swaps history for a summary, can be missing on Claude Platform. The Rust SDK and the CLI have no tool runner at all. The C#, Go, Java and PHP SDKs, plus the Python SDK in v1.0 and later, include a tool runner that doesn't support `compaction_control`.

Server-side compaction, which Anthropic's servers perform, is the alternative in all these cases. The Python engineer keeps the runner and passes the `compact_20260112` edit in the request's `context_management` parameter, and the Rust engineer uses server-side compaction at a token threshold.